**I'd like to log, next to each routed ticket, how Claude arrived at the label. Can I make that column required?**

Leave it optional. Claude can skip thinking when a ticket is simple, and those responses carry no `thinking` block at all.

To get the information when it exists, add this setting to the Claude API request:

```
thinking: {"type": "adaptive", "display": "summarized"}
```

The response's `thinking` blocks then hold a summary of how Claude reached the classification. In the Python SDK, where `message` is the response, you can collect them by type:

```python
thinking_blocks = [block for block in message.content if block.type == "thinking"]
```

An empty list is a normal result, so store nothing for that ticket and continue with the label.